Months ago, a veterinary clinic chain joined an early trial that let Claude reach its appointment tools, and now the link misbehaves. Before trying any fix, the engineer needs to know whether the current troubleshooting steps even cover this setup.

The answer depends on two things. First, the engineer checks whether it is a research preview MCP tunnel in Claude Enterprise: in claude.ai, such a tunnel's page shows a **Beta** badge or **Beta token**, or it has no **Connect tokens** section. Second, the engineer checks the installed release. For a research preview tunnel, the Claude Enterprise MCP tunnel troubleshooting steps apply only on release 3.0.0 or later. If the clinic runs an earlier release, those steps don't apply, and the engineer either follows the upgrade from research preview or contacts the company's Anthropic account team.